A request that passed validation under Claude API version `2023-06-01`, where an out-of-range `temperature` (outside 0.0 to 1.0) gives a 400, can fail under version `2026-10-21`. The newer version rejects three parameters outright, whatever their value and whichever model is called. Delete them before sending, since each one produces a 400: `temperature`, `top_p` and `top_k`.